**Summarize from here** is an action in the Claude Code rewind menu, which opens with `/rewind`. It compresses the conversation from the selected prompt forward into a summary, which frees context window space. A typical use is a verbose debugging session: select a prompt around the midpoint, summarize everything after it, and your initial instructions remain intact. Summarizing changes no files on disk, and the original messages stay in the session transcript.